`fundraise` is a skill that comes with SuperMe, a Claude marketplace plugin. According to SuperMe's listing, it is meant for when the user asks whether, when or how to raise money. The request can be casual: "should I raise now or wait", "how much should we raise at seed", "SAFE or priced round" and "how do I find angels" are the sample questions.